**Initials and a signature on a volunteer agreement**

Kwame has agreed to help at a community garden, and the coordinator has emailed a volunteer agreement as a PDF. It asks for his initials beside the tool-shed rules and his full signature at the end. He has no printer at home.

The `/sign` command in the PDF Viewer plugin for Claude covers both marks.

```
/sign
```

The plugin's marketplace listing describes the command as "Place a signature or initials image on a PDF". What goes onto the page is an image, and it can be of either a signature or initials. Kwame therefore relies on one command for the initials next to the rules and for the signature at the end.

PDF Viewer works in a live interactive viewer, and it lets users download the annotated copy after placing signatures. That downloaded file is what Kwame returns to the coordinator.